**Threaded Claude conversations in Ruby and PHP**

Ruby and PHP applications can send just the new messages of a long conversation by using message threads (beta) on the Claude Messages API. A helper for this is in the Ruby SDK from 2.2.0 and in the PHP SDK from 1.2.0. Creating it looks nearly the same in both languages, but the method that sends a turn has a different name in each: Ruby calls it `send_message`, while PHP calls it `send`.

```ruby
client.beta.messages.thread(...)  # create the helper
thread.send_message({...})        # send a turn
```

```php
$client->beta->messages->thread(...); // create the helper
$thread->send([...]);                 // send a turn
```